`com.anthropic:anthropic-java` is the name under which the Anthropic SDK for Java is published on Maven Central. The part before the colon, `com.anthropic`, is the group ID, and the part after it, `anthropic-java`, is the artifact ID. Both Gradle and Maven builds use these two identifiers, together with a version number such as 3.27.0, to add the SDK that gives Java applications access to the Claude API.